# Questions and answers on the Earnings Reviewer managed-agent template

**What job does the template do?**
The Earnings Reviewer (`earnings-reviewer`) is a managed-agent template that Anthropic publishes in the `anthropics/financial-services` GitHub repository. Given an earnings call and filings, it updates a financial model first and drafts a note afterward.

**Which part of the agent can write files?**
Of the template's three tiers, `note-writer` is the Write-holder. Its tools are `Read`, `Write` and `Edit`. It has no connectors, and it does not touch untrusted documents, which in this template means transcripts and press releases.

**What happens if earnings change the thesis and the DCF has to be rebuilt?**
A DCF is a discounted cash flow model. To have one rebuilt after an earnings-driven thesis change, the Earnings Reviewer emits a `handoff_request` for `model-builder`. The script `scripts/orchestrate.py` takes that request and routes it as a new steering event.

**What has to be set before deployment?**
Three environment variables are exported: `ANTHROPIC_API_KEY`, `FACTSET_MCP_URL` and `DALOOPA_MCP_URL`.

**Which command deploys the template?**
From the template's directory, `managed-agent-cookbooks/earnings-reviewer`, the deploy script is run with the slug as its argument. The full sequence is:

```bash
export ANTHROPIC_API_KEY=sk-ant-...
export FACTSET_MCP_URL=... DALOOPA_MCP_URL=...
../../scripts/deploy-managed-agent.sh earnings-reviewer
```

**Are the deploy script and the routing script the same thing?**
They are separate files with separate roles. `deploy-managed-agent.sh` deploys the template, and `scripts/orchestrate.py` routes a `handoff_request` as a new steering event.